**Depth calibration in the /case-brief skill**

The law-student plugin in Anthropic's claude-for-legal GitHub repository includes a skill called /case-brief. The skill describes a case brief as "a tool for remembering what a case does," and it does not fix one length for that tool. Some students want a one-line brief made up of the rule and the citation, and others want full treatment. The skill tells Claude to match the format the student prefers, which is recorded in this configuration file:

```
~/.claude/plugins/config/claude-for-legal/law-student/CLAUDE.md
```

That file holds the student's outline and brief preferences, meaning format and depth, along with learning style. If no format has been captured, the skill falls back to a default template with headings for Court, Facts, Procedural posture, Issue, Holding, Reasoning, Rule and Notes.

Stage of law school is the second input to depth. A 1L, a first-year student who is still learning to read cases, gets fuller briefs. A 3L, a third-year student doing bar prep, gets rules only.

Depth governs how much goes into each brief. It does not govern which cases deserve one. Among the things the skill says it does not do is tell a student what is on the exam. Its advice on that point is short: "Brief everything; the exam will surprise you." A student who asks /case-brief which cases will be tested is therefore pointed back to briefing all of them, at whatever depth suits that student.